One workspace for the animators and one for the sound engineers: that is how a film-effects house plans to keep two teams' agents apart. Both teams run tools on their own render machines, and the house uses Claude Models on Google Cloud (Anthropic managed) with a single project.

Workspaces won't provide that boundary. A worker for a Claude Managed Agents (beta) `self_hosted` environment, the custom-written process that executes tool calls on this platform, authenticates with Google Cloud credentials and holds `roles/claude.user` on the project. That role covers every workspace in the project, so either team's worker has access across both workspaces. Each team that needs separate access should get its own project, which also means its own Anthropic organization. For the effects house, that comes to two projects and two Anthropic organizations.